A price proposal, as the pricing-promotions skill defines it, has three parts: a few figures the tools returned, one staged change, and that change's preview. The skill belongs to the merchant agent in Anthropic's anthropics/commerce-agents repository, where every merchant write is staged, meaning held until a person approves it. The operator, the staff member working with the agent, makes the decision from the preview.